**Q: Odd one. In the Anthropic Sandbox Runtime, when I rerun a command I see violations from the previous run, and two long commands seem to share each other's. What's going on?**

A: Both symptoms follow from the default attribution key, the label violations are stored under, which is the wrapped command string. Keys compare on only their first 100 characters, so long commands sharing a prefix cross-attribute, and a rerun of the same text inherits earlier events. The README recommends an opaque per-invocation `commandId`, such as a tool-use id, in the fifth argument:

```typescript
const wrapped = await SandboxManager.wrapWithSandbox(
  command,
  undefined,
  undefined,
  undefined,
  { commandId },
)
```

Pass the same non-empty string to `annotateStderrWithSandboxFailures` or `getViolationsForCommand`. An empty `commandId` counts as none, which makes the command the key again.